**Writing a parser for `files/_data.jsonl`**

*Question:* I maintain an ingestion pipeline for Compliance API downloads of Claude Data dashboards and Claude Motion films. Can I enforce a strict schema on the JSONL lines and reject anything unexpected?

*Answer:* A strict schema is likely to break. In `files/_data.jsonl`, the content file in the ZIP from the Download Code Artifact Content endpoint, each line is a JSON object with a `type`. A `record` line has `collection`, `key` and `data`, and the format of those three is app-specific and can change without notice.

Have your parser ignore unknown types and unknown fields instead of failing on them. Handle `record` lines and read `whole` from the `end` line, which comes last. If records may be missing, `whole` is `false` and the file is named `files/_data.partial.jsonl`.